Eighteen tools let the hosted anthropics/commerce-agents merchant agent work with a back office on Managed Agents. Five stage changes: `stage_listing_update`, `stage_price_update`, `stage_inventory_action`, `stage_promotion` and `stage_campaign`. Ten others are `get_business_snapshot`, `query_metrics`, `get_campaign_performance`, `search_listings`, `get_listing`, `get_inventory_alerts`, `get_order_issues`, `get_pricing_context`, `get_pending_changes` and `recall_memories`. The last three are `discard_change`, `save_memory` and `apply_change`. All of them come from the MCP server named `merchant`.